App tools are tools that a developer registers in the UI of an MCP App, the interactive interface that an MCP server renders inside a Claude conversation. Claude calls them to change what the app shows, such as a list on screen or the rows that are selected. App tools need a connector backed by a remote server, and they aren't available in every organization.